A building contractor keeps receiving quotes as email attachments, and the figure he needs is usually buried inside a PDF. His developer's inbox assistant reads message bodies but has no dedicated function for attachments.

Bash can fill that gap. In its September 29, 2025 article "Building agents with the Claude Agent SDK," Anthropic describes bash as useful as a general-purpose tool that allows an agent to do flexible work using a computer. Its example email agent faces the same problem, since a user might have important information stored in attachments. Anthropic says Claude could write code to download the PDF, convert it to text, and search across it to find useful information. Those three steps match the contractor's need, so the developer's move is to give the Claude Agent SDK agent access to bash and scripts.